**When an email pasted into Claude may be used for training**

Text that a person copies out of Gmail, Drive, or Calendar and pastes into a Claude chat may help improve Anthropic's models under two conditions. The person is on a consumer product (for example Claude Free, Pro, Max, Ultra, or Claude Code with one of those accounts), and they have opted to let chats and coding sessions be used for training. Under the same conditions, Claude replies that contain specific connector information may also be used. Apart from that case, Anthropic does not train on data from the Google Workspace connectors.